A support ticket lands on Ben's desk at a small design agency: an illustrator tried to link the agency's asset tool to a Model Context Protocol (MCP) server, signed in, and got an error reading `error=invalid_client` where an approval screen should have appeared.

The tool registers through Client ID Metadata Documents, meaning its `client_id` is an HTTPS URL pointing to a JSON description that the authorization server fetches and validates. In MCP authorization (version 2026-07-28), when that validation fails, the authorization server returns an error response to the user with `error=invalid_client` or `invalid_request`.

Ben works through what the server validates: whether the document's `client_id` matches its URL, whether the request's `redirect_uri` is in the document's allowed list, whether the document structure is valid, and, optionally, whether a trust policy allows the domain. He passes that checklist to the tool's developer.